A student teacher preparing his first observed math lesson wants to know which wrong turns his students are likely to take and how to respond to them.

In Anthropic's `k12-lesson-differentiation` skill, that information comes from the Learning Commons Knowledge Graph when the connector is available. After resolving the lesson's standard and storing its `caseIdentifierUUID`, Claude is told to call:

```
find_misconceptions_for_standard(caseIdentifierUUID, subject="Mathematics")
```

From the results it extracts the 3 most relevant misconceptions. For each one it keeps just two parts, the student behavior and the teacher move, and rewrites them in its own words rather than copying them. If the call returns no results, the skill has Claude draft 3 misconceptions from training knowledge.